# Worked example: tracing where each Claude Code settings file came from

Priya installs Claude Code on a work laptop, clones `acme-app/`, and wants to know which settings files she has and who made them. The installer is ruled out at once, since installing Claude Code creates no settings file.

**`acme-app/.claude/settings.json` is already there.** The project uses Claude Code, and a teammate committed this shared project file. Her other repository, `api/`, has none, so she would create `.claude/settings.json` in that project folder herself if the team wanted one.

**A `managed-settings.json` file is on the laptop.** Her organization deployed it. Managed settings are neither created nor edited by the user.

**`acme-app/.claude/settings.local.json` doesn't exist yet.** This project local file would apply to Priya alone, in `acme-app/` only. She wants to try a different model before proposing it to the team, so she creates the file in her editor:

```json
{
  "model": "claude-opus-5-5"
}
```

Since she made the file by hand, she also adds it to `.gitignore`. Had Claude Code written it first, it would have added the file to her global git excludes, keeping it out of her commits with no action from her.

**`~/.claude/settings.json` is absent too.** Priya prefers to keep Claude Code's home-directory files on a different drive, so she sets `CLAUDE_CONFIG_DIR` to a folder there. From then on Claude Code keeps her settings, session history and plugins in that folder instead of `~/.claude`.